Claude Cowork was built as a separate place for bigger work, and Claude Design as a place for visual work, Anthropic explained on September 16, 2026. According to the company, people used both and reported that the frustrating part was deciding where a task belonged. Work started in one also did not carry into the other. Anthropic gave these as its reasons for making what Cowork and Design can do available from any Claude conversation.